`allow_package_managers` becomes mandatory when a Claude Managed Agents (beta) cloud environment combines `packages`, the software to preinstall, with `limited` networking. It belongs inside `networking` and has to be `true`, or the API answers the create request with a 400 error. This Python `config` satisfies the requirement:

```python
config={
    "type": "cloud",
    "packages": {"npm": ["express"]},
    "networking": {"type": "limited", "allow_package_managers": True},
}
```